**Q: TypeScript beginner here. I'd like each Claude message in my app's state to carry its own ID. Is an interface the right tool?**

Not on `Anthropic.MessageParam` in `@anthropic-ai/sdk` v1 (API version `2026-10-21`). That type used to be a single interface, and it is now a union: `UserMessageParam | AssistantMessageParam | SystemMessageParam`. An interface can't extend a union, and a class can't implement one. Use a type alias that joins the union with your extra field:

```typescript
// Worked before v1
interface StoredMessage extends Anthropic.MessageParam {
  id: string;
}

// v1
type StoredMessage = Anthropic.MessageParam & { id: string };
```

If your type only ever describes one role, you can instead name that role's type, such as `UserMessageParam`, in place of the union.